**Incident scenario: an intruder on a host with two Docker Compose MCP tunnel installs**

A Claude Enterprise organization runs installs for two MCP tunnels on one host, each in its own deployment directory. An intruder is suspected on that host. Suspicion of a cluster or host extends the compromise response to each tunnel installed there, so both tunnels are in scope.

An Owner and the engineer who runs the tunnel stack start at the same time. The Owner's first job is archiving, and the engineer's is saving logs.

In the first deployment directory, the engineer runs:

```bash
(umask 077; docker compose logs --timestamps > ~/tunnel-logs.txt)
```

In the second directory the command is the same, with another file name such as `~/tunnel-logs-2.txt`. Any additional project from a deployment directory that appears in `docker compose ls -a` gets the command again with `-p <name>` ahead of `logs`, writing to yet another file. Saving logs gets 1 minute at most. The files can contain sensitive data and are copied to a safe system, though not at the cost of a later shutdown.

From here, apart from the check of each tunnel, the engineer acts only on tunnels that are archived. When the Owner reports a tunnel archived, the engineer stops its stack from that install's directory:

```bash
docker compose down -t 0
```

Each other project from that directory is stopped with `docker compose -p <name> down -t 0`.